**Does a Go webhook handler need separate calls for the signature and the payload?**

No. For Claude Managed Agents webhooks, the Anthropic Go SDK checks the signature and produces a parsed event in one step. The check relies on `ANTHROPIC_WEBHOOK_SIGNING_KEY`. Your handler supplies the body in its raw form together with `r.Header`, then receives the event alongside an error to inspect. The beta method behind this is `client.Beta.Webhooks.Unwrap`.

```go
event, err := client.Beta.Webhooks.Unwrap(rawBody, r.Header)
if err != nil {
    return
}
fmt.Println(event.Data.Type)
```